At a cooking school, online classes run in a Zoom call embedded in the course page. The site's programmer wants to notice typed questions from students, show the recording status, and know when a device changes.

The Component View skill of the partner-built Zoom plugin in anthropics/knowledge-work-plugins names the events that the Zoom Meeting SDK Web Component View fires for these cases. `chat-on-message` carries chat messages and `recording-change` carries recording status. The two media device events are `media-sdk-change` and `device-change`.

```javascript
client.on('chat-on-message', (payload) => {
  console.log('Chat message:', payload);
});

client.on('recording-change', (payload) => {
  console.log('Recording status:', payload);
});

client.on('media-sdk-change', (payload) => {
  console.log('Media SDK:', payload);
});

client.on('device-change', () => {
  console.log('Device changed');
});
```

One handler differs from the rest. In the skill's example, the `device-change` callback takes no payload, while the other three callbacks each receive one.